**Decision guide: who deals with an accounts payable exception?**

Some problems with vendor bills are the owner's to settle and some are the vendor's. The ap-processor skill in Anthropic's small-business plugin therefore has Claude sort exceptions, meaning the problems it finds while checking bills, into three buckets before presenting them.

| If the exception involves | It goes to |
|---|---|
| A coding question, accepting a price increase, or short-paying | The owner, who decides |
| A quantity short, a missing invoice, or a charge for undelivered goods | The vendor, who must answer |
| A prior-period correction or anything already closed | The bookkeeper, who handles it |

**When the vendor must answer,** Claude writes a draft of the vendor-facing message and stops there, since the message does not send without approval. For the way a dispute interacts with a scheduled payment, the skill points to its `payment_run.md` reference.

**When the finding comes from a vendor statement,** the response depends on how the statement's open items differ from the ledger.

- If the item is on the statement and absent from the books, the skill takes it to be a bill that the owner never received. The vendor is asked for a copy, in keeping with missing invoices being the vendor's to answer.
- If the item is in the books and absent from the statement, it has often been paid and applied already. The skill says to confirm before chasing.
- If both records show the item with different amounts, the reason is usually a credit memo or a partial payment.